**Decision guide: what follows a finished run of the clinical-trial-protocol-skill**

The clinical-trial-protocol-skill (anthropics/life-sciences on GitHub) generates protocols for medical devices or drugs. These questions sort out the next move once a run ends.

**Which mode just finished?** After Research Only Mode, the skill tells Claude to display the location of the research summary and offer to continue with the full protocol. After Full Protocol Mode, Claude is to congratulate the user and display the protocol's location and next steps. The final output instructions also include a reminder of the skill's disclaimers, which contain the requirements below.

**Is the intervention a device or a drug?** The skill requires an FDA Pre-Submission meeting before a clinical study proceeds, and the type depends on the product. A medical device calls for a Q-Submission, and a drug calls for a Pre-IND meeting.

**Do any [TBD] items remain in the protocol?** If so, the sponsor must complete all of them before the study goes ahead.

**Has a biostatistician reviewed the work?** Biostatistician review and validation of the sample size are on the skill's required list.

**Has an IRB acted?** The skill requires both IRB review and IRB approval.

**Who else must be involved?** Three further requirements apply: clinical experts and regulatory consultants must be engaged, the protocol and the informed consent need legal review, and site investigators must review the protocol and give input.

According to the skill, each of these items is required before proceeding with the clinical study.